**Q: I run scheduled tasks with Claude Code on the web. Will I be told if a run can't start, or if cleaning up old sessions affects my tasks?**

The Claude Code 2.1.323 release (November 12, 2026) added a message to Claude Code on the web for each situation. The first is a failure notification, sent when a scheduled task's run can't start because its settings require a sandbox that isn't available where the task runs. That notification covers this specific cause of a failed start. The second is a warning in a cloud session's Delete dialog, shown when deleting the session will pause scheduled tasks that run in it. Read the Delete dialog before confirming, because deleting such a session pauses those tasks.